**Who starts the server when you test it locally**

To test a Python MCP server on your own machine, you hand its start command to the testing tool, which launches the server and communicates with it over MCP in the same way Claude Code would. First switch to the virtual environment that has the MCP Python SDK, then run:

```bash
npx @modelcontextprotocol/inspector python path/to/server.py
```

The `python path/to/server.py` part is the command that starts the server. The tool that receives it, `@modelcontextprotocol/inspector`, is the MCP Inspector.